One subagent in a DevOps incident-review tool keeps producing odd conclusions about server logs. The engineer needs two views of it: everything it did earlier, and a live feed of what it does next.

In a Claude Managed Agents (beta) multiagent session, that subagent runs in its own thread, an event stream with its own conversation history. The session-level stream gives only a condensed view of it, so the engineer reads the thread directly. `GET /v1/sessions/{sid}/threads/{tid}/events` lists the thread's events, and `GET /v1/sessions/{sid}/threads/{tid}/stream` streams them.

In the Python SDK, which sets the `managed-agents-2026-04-01` beta header automatically:

```python
history = client.beta.sessions.threads.events.list(thread_id, session_id=session_id)
live = client.beta.sessions.threads.events.stream(thread_id, session_id=session_id)
```

Both calls need the thread id and the session id. When reading the live stream to its stopping point, the tool breaks on `session.thread_status_idle` and checks that event's `stop_reason`.